# Briefing: What a /capacity-plan Report Contains

The capacity-plan skill in the Operations plugin of Anthropic's knowledge-work-plugins repository writes its results into a set markdown template. The report starts with a header naming the team or project, the period covered and the team size:

```markdown
## Capacity Plan: [Team/Project]
**Period:** [Date range] | **Team Size:** [X]
```

Six sections follow.

**Current Utilization** is a table with one row per person or role. It shows weekly capacity, allocated hours and available hours, and ends with a utilization percentage.

**Capacity Summary** rolls those rows up into total capacity, currently allocated hours and available hours per week. It also reports how many people are overallocated, defined as above 100%.

**Upcoming Demand** lists each project or initiative with its start, its end and the resources it needs in FTEs (full-time equivalents). A final column states whether the project is covered or has a gap.

**Bottlenecks** identifies two kinds of pressure: skills or roles that are oversubscribed, and stretches of time when a crunch occurs.

**Recommendations** is a numbered list whose options are hire, contract, reprioritize or delay.

**Scenarios** compares three courses of action. It describes what happens if the team does nothing, what changes if it hires, and what frees up if it deprioritizes a piece of work.

Read in sequence, the first two sections describe present supply, the next two describe future demand and where it strains the team, and the last two set out the choices.